**`group:read:admin`**

`group:read:admin` ("View groups") is a classic Zoom OAuth scope in the Group category. The Zoom plugin's classic scopes reference in `anthropics/knowledge-work-plugins` associates it with eight APIs, all of which read data:

- List groups
- Get a group
- List group members
- List group admins
- List group channels
- Get a group's settings
- Get locked settings
- Get a group's webinar registration settings